**Starting new Claude Desktop sessions at 1M context**

Before Claude Desktop v2.31226.0, a managed preference for 1M context moved the starting selection of the first model and nothing more. The release of 2026-10-08 widened this. Each model that both offers 1M and carries the preference got a single entry in the model picker, and its new sessions began at 1M regardless of the entry the user had chosen before. The managed configuration settings that changed in this way are `modelPrefer1mContext` and the `prefer1m` field of `inferenceModels` entries.